**`NO_COLOR` yields to the color flags; `FORCE_COLOR` does not**

`NO_COLOR` is an environment variable that the `ant` CLI's `--color` and `--no-color` flags both override. `FORCE_COLOR` is different: neither flag overrides it. By default, `ant` colors the standard output of a Claude API call only when that output goes to a terminal.

```bash
NO_COLOR=1 ant models retrieve --model-id claude-opus-5-6 --format json --color
```

Here `--color` turns color on despite `NO_COLOR`.